A cleanup job at an insurance-claims software vendor flags Slack channels where Claude looks unconfigured, meaning every stored value is empty. It flags dozens that staff use with Claude daily.

The job reads the wrong thing. In the Claude Tag API (beta, Claude Enterprise organizations only), which configures Claude as a teammate in Slack, a channel's `settings` holds only what that channel stores. Values inherited from the workspace or from the organization's Slack defaults don't appear there, so `settings` isn't the channel's effective configuration.

A channel with `"enabled": null` inherits whether Claude is on; the `null` doesn't mean off. To learn the outcome, the job has to read what applies in the channel. That check matters before any cleanup, because removing a channel from Claude Tag deletes its sessions and memory and can't be undone.